**I'd like a script to run right before Claude Code compacts the conversation, but only when it happens on its own, not when I type the command. Possible?**

Yes. Use the `PreCompact` hook event, which runs before a compact operation, and set its matcher according to the trigger:

| Matcher | Fires for |
| :- | :- |
| `manual` | `/compact` |
| `auto` | Auto-compact once the conversation reaches the auto-compact window, and idle compaction |

You want `auto`. Note that it covers idle compaction as well as the window-based kind. If your script returns JSON, skip `systemMessage` and `continue`, because Claude Code discards both fields for a `PreCompact` hook.